**Porting notes: four assumptions to drop when reading spend limit amounts**

Developers who arrive at the Claude Enterprise Spend Limits API from another billing system tend to bring these habits along. The examples use fields from a row of `GET /v1/organizations/spend_limits/effective`:

```json
{
  "amount": "50000",
  "currency": "USD",
  "period": "monthly",
  "source": { "type": "seat_tier", "seat_tier": "enterprise_standard" },
  "spend_limit_id": "spl_01XyZaBcDeFgHiJkLmNoPq",
  "period_to_date_spend": "31402.5"
}
```

**"Money is a JSON number in dollars."** Every monetary value is a string in minor units of the organization's billing currency, which means cents for USD. This member's monthly limit is $500.00, resolved from their seat tier. Parse as a decimal, divide by 100, and avoid binary floating-point for large values.

**"Cents are whole numbers."** `period_to_date_spend` can carry a fraction. Here `"31402.5"` is about $314.03, and a value like `"41280.125"` is equally valid, so an integer parser fails.

**"Null has one meaning."** On a member's effective row, a `null` `amount` means unlimited, and `"0"` means no use of Claude beyond the plan's included usage. On a configured row from `GET /v1/organizations/spend_limits/{id}`, `null` says only that no numeric limit is set. The effective row is the one that separates unlimited from included-usage-only.

**"The spend figure is a ledger balance."** `period_to_date_spend` counts spend since the current `period` started, but it might read `"0"` when the reading is temporarily unavailable. It is informational, not transactional.